**Q: Which Claude models support server-side compaction, and is it GA?**

It is a beta feature, not generally available. On the Claude API, server-side compaction is offered for Claude 4.6 and later models, plus Claude Mythos Preview. A Claude 4.5 model such as Claude Haiku 4.5 falls outside that range.

Compaction condenses the older portion of a conversation into a summary, automatically and on the server, so the exchange can continue beyond the context window limit. If your conversations often come near the limit and you want this behavior, choose a model from the supported group and plan around its beta status.